Someone who wants to get better at interpreting the responses of an AI such as Claude can start with how those responses are produced. A prediction process lies behind all of them, and one short tutorial breaks that process down along with how to read the results. The tutorial is the Claude Academy video titled "What happens when you talk to AI?", and it lasts 5 minutes.